**Removing a model while work is in progress**

Dropping a model from a third-party (3P) deployment of Claude Desktop does not switch jobs already underway, which stay on their model to the end. The new model list itself arrives in open apps with no restart. The exception is an edit bundled with another setting that requires restarting. Version 20.12914.0 introduced this handling on 2026-12-31 for the `inferenceModels` setting.